Guardant Health, a precision oncology company, integrated Bluenote's AI agents across key operations. Kenny Speer, Guardant's Vice President of Bioinformatics Software Engineering, said in Anthropic's Bluenote case study that the Claude-powered agents "generate first drafts of critical documents in minutes rather than days, while intelligently flagging areas that need human expert review." He also reported that QC agents in lab operations boosted specialized workflow efficiency by 40-50%.